A request to Claude containing "pre-earnings" or "earnings setup" matches the trigger list of one particular skill in Anthropic's anthropics/financial-services GitHub repository. So does a request phrased as "preview Q[X] for [company]", "what to watch for [company] earnings" or simply "earnings preview", where the brackets stand for the quarter and the company being asked about. All five phrasings point to earnings-preview, the skill in the earnings-reviewer agent plugin that builds analysis before a company reports its quarter.